**Q: Our company already runs Claude through a cloud provider. Is there something that connects the Claude add-in for Office to that provider directly?**

Yes. Claude for Microsoft 365 Install is a plugin listed in the Claude marketplace on claude.com, and its job is to provision direct cloud access for the Claude Office add-in. The listing names four kinds of backend it can set up: Vertex AI, Bedrock, Azure AI Foundry, or an LLM gateway. If your provider is one of the first three, or your traffic goes through an LLM gateway, it is among the options the plugin lists. The marketplace page has an "Add to Claude" link for adding the plugin.